**Q: Do the prebuilt skills count toward the skill limit in Claude Managed Agents, or is the cap only for custom ones?**

They count. The limit is up to 500 skills per session, with prebuilt and custom skills added together. A session using all four prebuilt skills named below has room for 496 more.

The prebuilt skills `xlsx`, `docx`, `pptx` and `pdf` are worth adding when the job produces those artifacts. An agent that only delivers a slide deck needs `pptx` and can skip the other three. Your own custom skills are identified by their `skill_id`, and each one you add uses a place in the same total of 500.